**One thinking setting across Fable, Mythos, Opus and Sonnet**

An application that sends raw HTTP requests to several current Claude model families can use the same extended thinking configuration for all of them. Whether the target is Claude Sonnet 4.6 or newer, Claude Opus 4.6 or newer, or Claude Fable or Mythos 5/5.1/5.2, the recommended mode on the Messages API is adaptive thinking. The body asks for it with this line:

```json
"thinking": {"type": "adaptive"}
```

Models older than Opus 4.6 and Sonnet 4.6 fall outside this recommendation and use `"type": "enabled"` with a `budget_tokens` value.